**Q: I've been through a fair number of plugin listings, and I want to check my reading of this one. Claude Md Composer includes just a single skill, correct?**

Correct. Under "What's included", the Claude marketplace listing for Claude Md Composer shows one item, a skill named `claude-md-composer`. That one skill covers all three of the plugin's tasks: auditing, composing, and refactoring CLAUDE.md files, which the listing refers to as memory files. Its description also states the purpose of this work, which is that the files "stay under the token budget." So whether the job is reviewing a CLAUDE.md, writing one, or restructuring one, `claude-md-composer` is the skill that handles it.